`between_tools` is the Claude Sonnet 5.5 thinking type with no up-front thinking. In a Claude API request that includes no tools, it makes the model reply without thinking beforehand. Accuracy drops on tasks requiring a few steps of working out, and adding "Think the problem through before you answer." to the system prompt changes nothing under this setting. Such requests belong on adaptive thinking.